A platform engineer, Fatima, maintains an automated setup that passes Claude Code a refresh token through the environment variable `CLAUDE_CODE_OAUTH_REFRESH_TOKEN`. A sign-in attempt is refused, and the output includes this line:

```
The refresh token in CLAUDE_CODE_OAUTH_REFRESH_TOKEN was used for this attempt
```

She is tempted to rerun the job with everything unchanged. Claude Code's recovery for this message has two steps, taken in order. First, Fatima reads the refusal printed above that line and fixes the problem it describes. Second, she sets `CLAUDE_CODE_OAUTH_REFRESH_TOKEN` to a new token, replacing the value that the failed attempt used. Both steps belong to the fix, so correcting the refusal and leaving the old token in the variable completes only half of it.